**Which branches should emit `error=access_denied`?**

*I'm reviewing a pull request for sign-up from our Claude connector and want to count the places where we send that error to Claude.*

Expect two. In this beta flow, Claude's request asks your authorization server for access to the person's account, and inside it your server sends its own sign-in request to `auth.claude.com`. You answer Claude's request with `error=access_denied` when:

1. The person declines on your permission screen, the page where they allow a client such as Claude.
2. Your sign-in request returned `access_denied`, you showed your login page with a way to cancel, and the person canceled.

Both redirects use the `redirect_uri` and `state` from Claude's request. In the second case the cancel triggers the redirect; the returned `access_denied` alone doesn't.